Role removal is a per-role test for a Keycloak realm that serves as the authorization server for a self-hosted Claude Managed Agents deployment's workload authorization grants. The administrator picks one role, removes only that role from the test agent's user, and has the agent call a tool that needs it. The session's deployment log must then have `did not accept`. The role is put back, and the next role gets the same treatment. Any change to roles calls for running this test again.